Three people at a small architecture studio have left comments on the same HubSpot deal over several months, and a partner wonders whether they contradict each other. The crm-autopilot skill in Anthropic's Small Business plugin includes a check for this in its worked deal cleanup example. The check is called notes hygiene, and it is the seventh and last item in the review list. It looks for conflicting notes from the last 90 days, a longer window than the 14 days of email and calendar events that the example pulls for context.

In the made-up Acme scenario the check finds nothing. The item reads "No conflicting notes found in the last 90 days" and is marked "No action." It still appears in the review, so the partner would know that the notes had been examined even when nothing needed approving.